Chen noticed that his formatting hook stopped running once his pipeline used Claude Code's `--bare` flag. His workaround was to pass the hook explicitly in the `--settings` JSON, then to package it in a plugin loaded with `--plugin-dir`. Neither attempt made it fire.

No route brings hooks back in bare mode. They don't run when passed with `--settings`, and they don't run when defined in the `hooks/hooks.json` file or the `hooks` manifest key of a plugin loaded with a flag. Agent SDK hook callbacks don't run in bare mode either.

Bare mode is meant for calls that don't need hooks, so Chen removes `--bare` from this pipeline step. He keeps in mind that without it, `claude -p` runs a project's `.claude/settings.json` hooks and connects its `.mcp.json` servers with no trust dialog.